**Q: I thought every Claude Code mod ran on its own thread. Why am I seeing "first-mod was unloaded: it crashed the hooks worker"?**

Installed mods don't get a thread each. They share one worker thread, the hooks worker. When that worker crashes or stops responding and Claude Code traces the problem to a particular mod, it unloads that mod and writes a line starting with its name:

```
first-mod was unloaded: it crashed the hooks worker
```

One cause is a hook that blocks the thread, such as a loop that never awaits. The fix is to correct the hook. If the worker stops three times and Claude Code can't trace the stops to one mod, it unloads every mod that isn't built in, and `/reload-plugins` loads them again.